An `Fn::Select` error while deploying the Enterprise Frontier Safeguards (EFS) CloudFormation template points to the stack name: it is not `anthropic-storage-<RoleDigest value>`, where `RoleDigest` is the 20-character parameter behind the role names. The failed attempt changed nothing, so put the correct value in both the stack name and the parameter. If a stack was already deployed with a wrong `RoleDigest` and "Test setup" has not yet passed, delete that stack along with its unused bucket and deploy again.